A genealogy service transcribes handwritten census pages, and its settings file has collected a different Claude model ID for each record collection added over the years. Five collections now come back empty, and the Messages API on the Claude API answers those requests with a 404 `not_found_error`, the response for a retired model.

All five IDs share one recommended replacement, `claude-opus-4-8`:

| ID in the settings file | Retired |
| --- | --- |
| `claude-opus-4-1-20250805` | August 5, 2026 |
| `claude-opus-4-20250514` | June 15, 2026 |
| `claude-3-opus-20240229` | January 5, 2026 |
| `claude-2.0` | July 21, 2025 |
| `claude-2.1` | July 21, 2025 |

The developer can replace each entry with `claude-opus-4-8`, an active model, and test transcription quality on sample pages. These dates apply to Anthropic-operated platforms. Amazon Bedrock and Claude Models on Google Cloud (Google managed) set their own schedules.